**Deleting Claude files across the direct API, AWS, Google Cloud and Foundry**

*Q: I assumed deleting files only had a form for Anthropic's own host. We use Claude through more than one platform. Is there a version for the clouds, and what changes?*

A: Delete File has curl examples for four platforms. All four use `-X DELETE`, a URL ending in `/v1/files/$FILE_ID`, and the header `anthropic-version: 2026-10-21`. The base URL and authentication differ:

| Platform | Host | Authentication |
|---|---|---|
| Direct Claude API | `api.anthropic.com` | API key as bearer token |
| Claude Platform on AWS | `aws-external-anthropic.$AWS_REGION.api.aws` | AWS SigV4 signing |
| Google Cloud (Anthropic managed) | `claude.googleapis.com` | gcloud access token as bearer token |
| Microsoft Foundry | `$ANTHROPIC_FOUNDRY_RESOURCE.services.ai.azure.com` | `api-key` header |

Google Cloud also places the project and workspace in the path, Foundry adds an `/anthropic` prefix, and AWS sends `anthropic-workspace-id`.